**A plugin's first build needs no promotion**

No promotion request is needed for the very first build of a plugin: creating the plugin makes that build the served version. Serving it does not by itself make the plugin available to members, which installation settings control. A CI pipeline should still record which version this is, as the one it intends to keep serving. In the Claude Enterprise Plugins API, the response to `POST /v1/organizations/plugins` supplies the ID in `latest_version_id`.